Priya inherited a customer-support agent that hands work to other agents, and she wants a list of exactly who it is allowed to call on. Her team manages Claude Managed Agents with the Anthropic Terraform provider, which is in public beta, so she reads the agent through the `anthropic_beta_agent` data source.

The list is `multiagent.coordinator.agents`, the agents a coordinator may spawn as session threads. Each entry is either an `advisor` or an `agent`. An `advisor` entry has one read-only string, `model`, the advisor model id. An `agent` entry has a read-only `id` (String) and `version` (Number), because each agent is resolved to a specific version.

```hcl
data "anthropic_beta_agent" "support" {
  agent_id = var.agent_id
}

output "coordinator_agents" {
  value = data.anthropic_beta_agent.support.multiagent.coordinator.agents
}
```

The `multiagent` attribute itself is null when the agent is single-threaded.